**Verify role: five permissions granted ahead of use**

The verify role, which handles "Test setup" and later checks in the Enterprise Frontier Safeguards (EFS) Amazon S3 Terraform file for a customer-held bucket on Claude Platform, holds five grants for calls that Anthropic did not make when the file was written. They are there so that a later use needs no update:

- `ReadInventoryManifests`: `s3:GetObject` on `manifest.json` and `manifest.checksum` under `inventory/` and `safeguards-data/inventory/`
- `ListInventoryReports`: `s3:ListBucket` on those two prefixes
- `ReadBucketTags`: `s3:GetBucketTagging`
- `ReadIntelligentTieringConfiguration`: `s3:GetIntelligentTieringConfiguration`
- `DescribeBucketKey`: `kms:DescribeKey`